Just after she stopped speaking to Claude Code, a researcher realized that she had named the wrong dataset. The microphone was already off, but the text had not finished arriving, and she assumed it was too late to take it back.

It isn't. In Claude Code CLI voice dictation, `Esc` and `Ctrl+C` cancel a recording in progress, and at the prompt both keys also cancel while a finished recording's transcript is still processing. With no panel, question, or permission prompt open, she presses either one. Cancelling discards the transcript and returns the prompt to what it held before she began recording.

There is one exception to that restore. If she edited or submitted the prompt during recording or processing, it stays as she left it.